# Decision guide: which dictation to use with Claude for M365

People who want to speak prompts to Claude in Excel, PowerPoint, Word, or Outlook have up to three tools to consider: the dictation built into the Claude for M365 add-in, the dictation built into the operating system, and the Office application's own dictation feature. Two questions settle the choice.

**Question 1: Are you in a desktop application or in Office on the web?**

Claude's dictation needs the desktop version of Excel, PowerPoint, Word, or Outlook. An add-in hosted in a browser has no access to the microphone, so Office on the web does not get the feature. On the web, turn to your operating system's dictation or the dictation feature of the Office application.

**Question 2: How does your organization connect Claude for M365?**

Only organizations on direct Claude authentication can use Claude's dictation. A connection through a third-party platform is not supported. Examples of such platforms are Amazon Bedrock, Google Cloud Vertex AI, Microsoft Foundry, and an LLM gateway. The same two substitutes apply here: operating system dictation or Office dictation.

| Where you work | Connection | What to use |
|---|---|---|
| Desktop application | Direct Claude authentication | Claude's dictation |
| Desktop application | Third-party platform | Operating system or Office dictation |
| Office on the web | Direct Claude authentication | Operating system or Office dictation |
| Office on the web | Third-party platform | Operating system or Office dictation |

The two conditions are independent. Moving from the browser to the desktop application enables Claude's dictation only if the organization also uses direct Claude authentication.